The address `mcp.windsor.ai` is where Windsor.ai's search advertising plugin for Claude connects. That plugin, Windsor.ai for Search Ads, reports on and manages search ads in Google Ads, Microsoft Ads (Bing Ads) and Yahoo! JAPAN Ads through Windsor.ai. The component that makes the connection is a connector, and the marketplace listing calls it Windsor Search Ads.